A newsroom engineer shows article summaries to editors as the Claude Messages API streams them. Some summaries end abruptly, and she wants to tell editors whether a reply finished naturally or hit a length limit. She has been checking whether the last character is a period.

The `message_delta` stream event carries this information. Its `delta` object has four fields, each of which can be null: `container`, `stop_details`, `stop_reason` and `stop_sequence`. A `stop_reason` of `"end_turn"` means the model reached a natural stopping point, while `"max_tokens"` means the response reached her `max_tokens` limit or the model's maximum.

```python
if event["type"] == "message_delta":
    reason = event["delta"].get("stop_reason")
    usage = event["usage"]
```

Alongside `delta`, the event has a `usage` object of type `MessageDeltaUsage`, which reports billing and rate-limit usage. Her Python handler records both from the same event.